Keeping Claude Fable 5 productive while its helper agents are busy takes only a couple of sentences in the prompt. Tell the model to pass independent subtasks to those helpers, called subagents, and to continue working as they run. Add the two conditions for stepping in: a subagent has strayed from its task, or it lacks context that it needs. Together these points make up a short delegation instruction.